A `thinking` or `redacted_thinking` block in a Claude conversation is closed to the developer, who can neither read nor edit what is inside. Any such block can repeat a secret, personal data or injected text that appeared before it, so the remedy is deletion. Setting `prefix_mismatch_behavior` to `"drop_block"` is no substitute: requests keep succeeding, but the blocks remain in the stored history along with whatever they repeat.